Get Plugin Marketplace, a Plugins API endpoint of the Claude API for Claude Enterprise organizations, can be called with curl. The command reads the marketplace's ID from `MARKETPLACE_ID` and sends the key in `ANTHROPIC_API_KEY` as a bearer token. It includes `anthropic-version`, which is required when the optional `anthropic-beta: ce-plugins-2026-09-01` header is absent.

```bash
curl https://api.anthropic.com/v1/organizations/plugin_marketplaces/$MARKETPLACE_ID \
    -H 'anthropic-version: 2026-10-21' \
    -H "Authorization: Bearer $ANTHROPIC_API_KEY"
```